`StreamStreaming`, `Retrieve` and `List` are the three C# SDK calls that begin a Claude Managed Agents reconnect (beta), and they run in that order. The first opens the new stream through `WithRawResponse`, the second supplies the session's `Status`, and the third supplies the history, read with `Paginate()`. History items expose the same `.Value` types as stream events.

```csharp
var events = client.Beta.Sessions.Events;
using var stream = await events.WithRawResponse.StreamStreaming(session.ID);
var status = (await client.Beta.Sessions.Retrieve(session.ID)).Status;
var history = (await events.List(session.ID)).Paginate();
```